**Claude's enterprise strengths as listed in 2024**

*Q: I'm tracing how Claude was pitched to businesses around the Claude 3 generation. Which capabilities were highlighted for enterprise use back then?*

Four appear in the evaluation set of the Claude Cookbook's Retrieval Augmented Generation guide, published July 2, 2024:

- A context window of 200K tokens.
- Tool use, which allowed integration with specialized applications.
- Multimodal input.
- Enterprise-grade security and data handling for sensitive information.

These were the key points of the reference answer to a question on enterprise capabilities, and a generated answer passed the guide's evaluation by covering all four accurately. Read the list as a record of the Claude 3 era, since it describes what was highlighted at that time and makes no statement about later models.